Just-In-Time (JIT) and Just-Enough-Administration (JEA) with automatic expiration make up the Advanced tier of privilege scoping in Anthropic's guide "Zero Trust for AI agents". Permissions are granted only at the moment of need, scoped to specific resources for specific durations, and revoked automatically after task completion or timeout. According to the guide, this ensures that no standing access persists beyond what is actively needed.